Dropping the `anthropic-beta: telemetry-destinations-2026-08-11` header from Claude API telemetry destination requests changes where a parser must look. The last error and the two timestamps for a destination (an endpoint that receives OpenTelemetry spans) move one level deeper. `delivery_health.last_success_at` is now `delivery_health.traces.last_success_at`, `delivery_health.last_error_at` is now `delivery_health.traces.last_error_at`, and `delivery_health.last_error` is now `delivery_health.traces.last_error`. A cleanup job that read `id` from the response after deleting a destination finds that value under `telemetry_destination_id`.